# One endpoint, three platforms: Retrieve a Memory compared

Retrieve a Memory is a beta endpoint that returns a single memory (a text document in a memory store) for `GET /v1/memory_stores/{memory_store_id}/memories/{memory_id}`. That suffix is common to all three platforms below. The host, the credentials, and the handling of the workspace are what differ.

**Claude API.** The request goes to `api.anthropic.com` with an API key as the bearer token, and it names no workspace.

```bash
curl https://api.anthropic.com/v1/memory_stores/$MEMORY_STORE_ID/memories/$MEMORY_ID \
    -H 'anthropic-version: 2026-10-21' \
    -H 'anthropic-beta: agent-memory-2026-07-22' \
    -H "Authorization: Bearer $ANTHROPIC_API_KEY"
```

**Claude Platform on AWS.** The host is regional, the request is signed with SigV4, and the workspace travels in a header.

```bash
curl https://aws-external-anthropic.$AWS_REGION.api.aws/v1/memory_stores/$MEMORY_STORE_ID/memories/$MEMORY_ID \
    -H 'anthropic-version: 2026-10-21' \
    -H 'anthropic-beta: agent-memory-2026-07-22' \
    --aws-sigv4 "aws:amz:$AWS_REGION:aws-external-anthropic" \
    --user "$AWS_ACCESS_KEY_ID:$AWS_SECRET_ACCESS_KEY" \
    -H "x-amz-security-token: $AWS_SESSION_TOKEN" \
    -H "anthropic-workspace-id: $ANTHROPIC_AWS_WORKSPACE_ID"
```

**Google Cloud (Anthropic managed).** The host is `claude.googleapis.com`, the URL embeds both project and workspace, and gcloud supplies the token.

```bash
curl https://claude.googleapis.com/v1/projects/$ANTHROPIC_GOOGLE_CLOUD_PROJECT/locations/global/workspaces/$ANTHROPIC_GOOGLE_CLOUD_WORKSPACE_ID/invoke/v1/memory_stores/$MEMORY_STORE_ID/memories/$MEMORY_ID \
    -H 'anthropic-version: 2026-10-21' \
    -H 'anthropic-beta: agent-memory-2026-07-22' \
    -H "Authorization: Bearer $(gcloud auth application-default print-access-token)"
```

The endpoint's header list has three entries, and each is marked optional. `anthropic-version` and `anthropic-workspace-id` are strings, while `anthropic-beta` is an array of AnthropicBeta values. Of these three requests, only the AWS one sends `anthropic-workspace-id`; the other two headers are present in every case. When adapting a script from one platform to another, change the URL prefix and the authentication lines, then check whether the workspace belongs in a header (AWS), in the URL (Google Cloud), or is absent (Claude API).